During an esports tournament, a commentary assistant on Claude Opus 5.5 gets rule updates as system messages partway through the conversation. Its chat table has only two roles, user and assistant, so after a server restart those updates vanish or are regenerated from the current rulebook.

Mid-conversation `role: "system"` messages belong to the history that preserved thinking on the Claude API verifies before it accepts a replayed `thinking` block. Re-rendering one in place is diagnosed as `system_block_rerendered`, and dropping several as `system_blocks_stripped`. A sub-agent transcript replayed without its system messages hits the same problem. The diff script `prefix_diff.py` shows `messages[i] (system) changed` or `removed`.

The table needs to keep these messages with the transcript, in position, and replay them verbatim. A later rule change goes out as a newly appended system message.